**Q: Our team is looking at the claude-docs plugin, and I want to make sure I've understood it. If I ask Claude to draft a proposal for my colleagues, it gets written in Claude Docs and I'm handed a link, right?**

Yes, that's right. The claude-docs plugin, from Anthropic's anthropics/claude-tag-plugins repository on GitHub, connects Claude to Claude Docs. With it, a request for a document meant for other people goes to Claude Docs, and Claude gives you the doc's link when the doc is drafted. A proposal for your colleagues fits that description. The plugin's README names three examples of such documents: a spec, a proposal, and a write-up of a plan. The condition it states concerns the audience, namely that the document is meant for other people.